**Getting a plan into the message stream in the Claude Agent SDK**

An agent in plan mode may print its plan as text, or it may save it with the Write tool to `~/.claude/plans/` or a custom path. A program that wants to store the plan itself can steer toward the first outcome through the prompt: forbid the Write tool, require the plan in the response text so it arrives in the message stream, and ask for `<plan>` XML tags so it can be separated from surrounding prose. The Claude Cookbook chief of staff notebook (Python) puts these rules in its `PLAN_PROMPT` string, used with `permission_mode="plan"`. An excerpt:

```text
- The plan content MUST appear directly in your response between the XML tags
- Do NOT use Write, Edit, or any file-saving tools
```